An uploaded QuickBooks vendor CSV is processed by the tax-season-organizer skill in Anthropic's small-business plugin by mapping five columns: payee name, amount, date, payment method and EIN/SSN status. After that, the aggregation and threshold logic is identical whichever way the data arrived. The CSV is a fallback, since the skill tries the live connector first. If the QuickBooks MCP later exposes vendor payment records directly, that first attempt succeeds, the fallback is skipped, and the skill needs no change.